**What extended thinking guards against**

Extended thinking, the Claude feature that has the model reason step by step before its final response, targets one specific failure mode. A model that is given a multi-step question and replies immediately can be wrong while sounding confident. Extended thinking gives Claude room to work through the steps first and answer second. Claude Opus 5 has thinking on by default and decides dynamically when to use it.